**Q: Am I right that the balance sheet in a datapack-builder workbook checks that it balances and also works out working capital?**

Yes on both counts. The datapack-builder skill in Anthropic's Investment Banking plugin tells Claude to verify Assets = Liabilities + Equity on Tab 3 (Balance Sheet) and to include a working capital calculation. The tab shows financial position at period end in five groups:

- Current assets: cash, AR (accounts receivable), inventory, prepaid, other
- Long-term assets: PP&E (property, plant and equipment), intangibles, goodwill, other
- Current liabilities: AP (accounts payable), accrued expenses, current portion of debt, other
- Long-term liabilities: long-term debt, deferred taxes, other
- Shareholders' equity: common stock, retained earnings, other

The skill also calls for consistent date labeling on this tab.